Planning a close calendar, following how far a month-end close has progressed, finding what blocks it and ordering its activities day by day are the jobs assigned to one skill in Anthropic's finance plugin. That skill handles them by sequencing tasks, mapping their dependencies and tracking their status. It is named `close-management`, and it lives in the anthropics/knowledge-work-plugins repository on GitHub under the path `finance/skills/close-management/SKILL.md`. Among the metadata fields at the head of that file is this setting:

```yaml
user-invocable: false
```